**Migration checklist question: besides the `multiagent` block, does anything else belong in the update that takes my agent off `coordinator` with workflows enabled?**

Yes, the system prompt. A Claude Managed Agents (beta) agent starts a workflow run, a background run of many agents in phases, when its `system` prompt says the task calls for one. When you move from `coordinator` to `multiagent_20261001` with `workflows: {"type": "enabled"}`, include the line that says when to start a run in that same `agents.update()` call, not in a later one. These are the two values to send together, in Python:

```python
system = ("You coordinate engineering work. For a change across many files, "
          "start a workflow run that reviews them in parallel.")
multiagent = {
    "type": "multiagent_20261001",
    "subagents": {"type": "enabled", "predefined_agents": [reviewer.id],
                  "inline_agents": {"type": "disabled"}},
    "workflows": {"type": "enabled", "predefined_agents": [reviewer.id],
                  "inline_agents": {"type": "disabled"}},
}
```

Give new sessions a budget, because every agent in a run uses tokens.